A standalone review of TRES Finance rollup rules yields a findings block for each rule: flat bullets with concrete evidence, no entry for a check that found nothing, and an impact line every time. Vetting candidates before creation yields something shorter, a single line per candidate handed back to the tres-rollup-rules skill along with any overlap notes:

```
<#> <name>: PASS (<subtx>/<tx> sub-txs)
```

The alternatives to PASS are `DROP — <reason>` and `FIX — <change>`. These are the Mode B and Mode A outputs, respectively, of tres-rollup-review in the TRES Finance plugin for Claude Code.